**Q: I defined a subagent in the Claude Agent SDK and left the `tools` line off because I wasn't sure what it needed. Does that mean it has no tools at all?**

It means the opposite. In the Claude Agent SDK, a subagent is a separate agent instance that your main agent spawns for a focused subtask, and the `tools` field in its definition is what narrows its abilities. When you leave that field out, nothing is narrowed: the subagent inherits every tool available to subagents, which amounts to full access.

If you want it restricted, name the tools explicitly, for example `tools=["Read", "Grep", "Glob"]` in Python or `tools: ["Read", "Grep", "Glob"]` in TypeScript. Omit the field only when full access is what you intend.